**Q: I'm new to this. What does the S&P Global earnings preview skill show for growth if a company lost money a year ago, or if last year's number for a business segment isn't there?**

The `earnings-preview-single` skill, in the S&P Global plugin of Anthropic's financial-services repository, gives each case its own label. Year-over-year (y/y) growth in earnings per share (EPS) follows the same logic as revenue growth: current quarter minus year-ago quarter, divided by the year-ago quarter. When that base-period EPS is negative, the skill has Claude show "n.m." in place of a percentage.

For segments, Claude matches each segment by name to the year-ago quarter. If the prior-year row is missing, the figure is noted as "y/y not available" and is not estimated.